Tomás organizes a local developer meetup, and an attendee has asked him why the Model Context Protocol (MCP) project bothered with formal roles when casual agreement had carried it so far.

The reasoning is laid out in SEP-932, a Specification Enhancement Proposal created on 2025-07-08. It argued that as MCP grew in adoption and complexity, informal decision-making lacked four things: transparency into how decisions were made, participation pathways for contributors to influence direction, accountability through a structure for resolving disputes, and scalability as the community and technical complexity grew.

It also named four risks of going without formal governance: fragmentation of the ecosystem, unclear or inconsistent technical decisions, reduced community trust and participation, and an inability to manage contributions effectively at scale. Tomás can present these as the project's July 2025 motivation, since SEP-932 is a Final, historical record that omits later changes.